Where an organization runs Claude decides what secret its usage reports need. On Claude Models on Google Cloud (Anthropic managed) or Claude Platform on AWS, that cloud platform's own credentials are used. Outside those platforms, an Enterprise customer and a Console customer differ: the Claude Enterprise organization needs a `read:analytics` key, while the Claude Console organization needs an Admin API credential, either a Console Admin API key or another one such as an `org:admin` access token. These rules govern the Usage and Cost Analytics API, currently in beta.